An agent in self-hosted Claude Managed Agents isn't told up front by the server which branches accept its pushes. It hears the allowed branch names from the server only once a push has been refused. To direct the work to the right place from the first attempt, state the target branch in your prompt, choosing one that the server's `git.allowed_push_refs` setting permits.